Monthly API credits on a Claude Max, Ultra, or Team plan are claimed by linking a Claude Console organization to the plan. After the link is made, the credits go to that organization each month. A subscriber who doesn't have a Console organization yet can create one during the claim flow or at platform.claude.com.